How much warning does a school district get before the Claude model behind its lunch-menu translator goes away? The contractor who built the tool needs an answer for a maintenance agreement, and the district may later move from the Claude API to Microsoft Foundry.

For publicly released models, Anthropic gives at least 60 days' notice before retirement. The announcement appears on the model deprecations page, and Anthropic also emails customers who have active deployments of that model on the Claude API.

The email is tied to the Claude API. Anyone using a cloud platform, even an Anthropic-operated one such as Microsoft Foundry, should check which retirement dates apply there instead of counting on a message. The contractor can write a 60-day minimum into the agreement for publicly released models and add a recurring check of the deprecations page, which becomes the step to rely on if the district switches platforms.